# Code Review: Settings for Threshold Compaction in a Python Service

**Change under review.** A Python chat service calls Claude Opus 5.5 through the Messages API on Microsoft Foundry (hosted on Azure). The author wants threshold compaction, the beta Claude Platform feature that summarizes older context server-side when input tokens reach a trigger. The pull request defines two application constants:

```python
COMPACTION_BETA_HEADER = "compact_20260112"
COMPACTION_EDIT_TYPE = "compact_20260112"
```

**Comment 1: the header value is wrong.** One string has been reused for two jobs. The beta header that the Messages API requires for this feature is `compact-2026-01-12`, written with hyphens and a separated date. The underscored `compact_20260112` is the edit type, and it belongs in `context_management.edits` in the request. The corrected constants are:

```python
COMPACTION_BETA_HEADER = "compact-2026-01-12"
COMPACTION_EDIT_TYPE = "compact_20260112"
```

**Comment 2: keep both.** The author asked whether the edit makes the header redundant. It does not. A beta header is what grants access to an experimental feature or new model capability that has not yet joined the standard API, and threshold compaction is still in beta. The edit is how a given request opts in to compaction.

**Comment 3: the model is fine, but the fallback is not.** Azure-hosted Foundry supports threshold compaction on seven models: Claude Haiku 5.5, Claude Sonnet 5, Claude Sonnet 5.5, Claude Sonnet 5.6, Claude Opus 4.8, Claude Opus 5 and Claude Opus 5.5. The primary model is covered. The pull request description names Claude Sonnet 4.6 as a fallback, and that model is listed only for Foundry hosted on Anthropic, as are Claude Opus 5.6, Opus 4.7, Opus 4.6 and the Fable and Mythos models. Pick a fallback from the seven, such as Claude Sonnet 5.5.